**I've been in one Claude Code session all day with auto mode on, and now it's asking me for permission again and saying something about a context window. Why?**

Your conversation has grown too long for the request Claude Code sends to auto mode's classifier, and Claude Code couldn't compact it on its own. You'll see:

```text
Auto mode classifier transcript exceeded context window — falling back to manual approval (try /compact to reduce conversation size)
```

In an interactive session, auto mode falls back to a normal permission prompt for that action, so approve or deny it yourself. Then run `/compact` to shrink the conversation so that later actions fit in the classifier's window again.